A line count shows 480 lines in the file that teaches Claude a newsroom's house style, and the sports desk wants to add 90 more for score formats. The developer of the editing tool wonders whether length matters.

It does. The file is the `SKILL.md` of an Agent Skill on Claude Platform, and its body should stay under 500 lines for optimal performance. Content should be split into separate files when the body approaches that limit, so at 480 lines the split is already due.

She moves the desk-specific rules into their own files within the Skill's folder and leaves links in `SKILL.md`:

```markdown
**Sports**: See [reference/sports.md](reference/sports.md)
**Politics**: See [reference/politics.md](reference/politics.md)
```

Claude reads such additional files only as needed, so a politics edit does not require the score-format rules.